`spawn claude ENOENT` is the kind of error an MCP client shows when it tries to launch `claude mcp serve` and can't find the `claude` command. Fix it by giving the client the full path to the Claude Code executable. On macOS or Linux, print the path with:

```bash
which claude
```

Then put it in the `command` field:

```json
{
  "mcpServers": {
    "claude-code": {
      "type": "stdio",
      "command": "/full/path/to/claude",
      "args": ["mcp", "serve"],
      "env": {}
    }
  }
}
```